**Q: Does the Pixeltable plugin ship with any agents? How many?**

It ships with two specialist agents, a Pipeline Architect and a Debugger. The Pipeline Architect designs Pixeltable schemas for multimodal machine learning pipelines, while the Debugger diagnoses pipelines that are failing or stale. According to the plugin's listing in the Claude marketplace, both agents encode best practices and anti-patterns specific to Pixeltable, so that users avoid common pitfalls. The pair is part of the Pixeltable plugin, which helps people build multimodal AI applications with Pixeltable's declarative table framework, and you get their guidance by asking questions in plain language.